**What are the shell scripts under `image-build/` in the self-hosted Claude Managed Agents release archive for? Do I need them if I make my own image?**

A custom sandbox image needs two of them, and both run before the worker starts.

| Archive file | Copy it to | Job |
| --- | --- | --- |
| `image-build/with-repositories.sh` | `/usr/local/bin/cma-with-repositories` | Clones the repositories of one session |
| `image-build/with-egress.sh` | `/usr/local/bin/cma-with-egress` | Points the session's tools at the egress gateway, if your server runs one |

The installed names differ from the archive names: they gain a `cma-` prefix and lose the `.sh` extension. Mark both files as executable after copying them. They then go in front of the worker's command, unless your image runs the archive's `kubernetes/sandbox/worker.sh`, which handles that.